**Looping over every message batch in Go**

*Do I have to write my own page-fetching logic to list all my batches from the Claude API?*

No. The Anthropic Go SDK provides `.ListAutoPaging()` methods for paginated list endpoints. They return an iterator that walks through items across all pages and requests further pages as needed:

```go
iter := client.Messages.Batches.ListAutoPaging(context.TODO(), anthropic.MessageBatchListParams{
	Limit: anthropic.Int(20),
})
for iter.Next() {
	messageBatch := iter.Current()
	fmt.Println(messageBatch.ID)
}
if err := iter.Err(); err != nil {
	panic(err.Error())
}
```

`iter.Next()` drives the loop, and `iter.Current()` gives you the item for that pass. Once the loop finishes, check `iter.Err()` to see whether an error occurred.